No guaranteed grace period separates verifier support for a new leaf format from the moment your beta Access Transparency log begins using it. Teams with their own verification code must add the format's fields and the entry-rebuild rule ahead of that moment. Teams on Anthropic's open-source tool lose nothing by moving early, as a newer release continues to verify the older leaf versions. The practice is to install each such `axt-verify` release on publication, the same way as before:

```bash
go install github.com/anthropics/axt-verify/cmd/axt-verify@latest
```